**Finding the reason a Google sign-in failed**

Kwame works the help desk at a retail chain. A store-planning analyst tells him that connecting Claude Desktop to BigQuery "just doesn't work", and Kwame has been asking for descriptions over chat without getting anywhere.

The evidence is in a log file. For Claude Desktop on third-party inference, sign-in error messages for Google's remote MCP servers are written to `main.log`, in the logs directory on the user's own device. Kwame asks the analyst for that file and looks for two messages:

- `client_secret is missing` after a successful browser sign-in means the server's entry has no **Client secret**.
- `invalid_client` means the secret doesn't belong to the OAuth client named in **Client ID**, or it was deleted in Google Cloud.

Both point to the server's entry, so Kwame passes the message to the administrator who maintains it.